**An older Project instructions entry after a Claude Code upgrade**

A settings file written before Claude Code v2.1.285 may hold the **Project instructions** option, the one governing `AGENTS.md` files, under a shorter plugin ID than current files use. That entry keeps working, because later versions accept both names when they read `pluginConfigs`, where plugin options are stored. The current ID of the built-in plugin is `cc-plugin-agents-md@builtin`, and the ID it had before v2.1.285 was `agents-md@builtin`.